A robotics firm has two Google Kubernetes Engine (GKE) clusters running log-analysis agents. Staging is on 1.35, production has reached 1.36.3-gke.1767000, and both still use the old sandbox format. The team has to decide which is more urgent.

For self-hosted Claude Managed Agents still on the Agent Sandbox add-on's `v1alpha1` API, the GKE version decides:

| GKE version | APIs | Action |
| --- | --- | --- |
| Before 1.36.3-gke.1767000 | `v1alpha1` is served | Hold upgrades, then move to `v1beta1` |
| 1.36.3-gke.1767000 or later, but before 1.37.2-gke.1325000 | Both are served | Hold upgrades and move immediately |

Production falls in the second row, where unmoved sandboxes can break even though both APIs exist. It needs the hold and an immediate move. Staging falls in the first row, so the team holds its upgrades with a maintenance exclusion and finishes the move before the exclusion ends.